**When a co-written document counts as ready**

Two things must hold before testing of a draft can stop: a fresh Claude instance, known as Reader Claude, gives correct answers to questions consistently, and it raises no new gaps or ambiguities. The standard does not change with the method, so it applies equally whether Claude ran the test through sub-agents or the user ran it by hand. This is the exit condition of Reader Testing in doc-coauthoring, a skill in Anthropic's anthropics/skills GitHub repository.